**Removing a skill version with a Foundry API key**

A Foundry resource name and its API key are the platform-specific values needed to delete one version of a skill on Microsoft Foundry. The resource name becomes the start of the hostname, and the key is sent in a header named `api-key`:

```bash
curl https://$ANTHROPIC_FOUNDRY_RESOURCE.services.ai.azure.com/anthropic/v1/skills/$SKILL_ID/versions/$VERSION \
    -X DELETE \
    -H 'anthropic-version: 2026-10-21' \
    -H "api-key: $ANTHROPIC_FOUNDRY_API_KEY"
```

`$SKILL_ID` and `$VERSION` select what is removed. The endpoint behind this curl request is Delete Skill Version, listed in the beta Claude API reference.